**Q: I'm new to agile tools and keep seeing the word "epic" in the Canopy spec. What kinds of work items does the app have, and what exactly is an epic there?**

Canopy, the JIRA-like app specified by the build plan in Anthropic's archived `riv2025-long-horizon-coding-agent-demo` repository, has five issue types: epic, story, task, bug and subtask.

An epic is a large body of work that spans multiple sprints. It contains child issues, which can be stories, tasks or bugs, and its progress is calculated from those children. Epics are displayed on the Roadmap timeline and can have due dates for that timeline. They are also color-coded for visual identification.